`resources.github_repository` is the nested attribute of the `anthropic_beta_deployment` resource, in the Anthropic Terraform provider, that describes a repository to clone. Its `url` string is the GitHub URL of the repository. Its `mount_path` string is the mount path in the container and defaults to `/workspace/<repo-name>`.

```terraform
github_repository = {
  url        = "https://github.com/<owner>/<repo-name>"
  mount_path = "/workspace/<repo-name>"
}
```